The `handoff` skill, stored at `skills/handoff/SKILL.md` in Anthropic's On-Call Kit repository (anthropics/oncall-kit), is a markdown instruction file that tells Claude how to write the weekly on-call handoff. Its description sets the goal as "everything the incoming on-call needs, triage-ready, posted to the channel at shift boundary." The skill is used when the weekly routine fires, and also when someone asks for a handoff, a shift summary, or to "catch the next on-call up".